A team lead new to building agents keeps getting stuck in design discussions. He cannot say how a helper agent differs from the one at the top, and he treats every piece of attached code as the same kind of thing.

The Claude Agent SDK workshop (anthropics/agent-sdk-workshop, Python SDK) names these as the two distinctions that confuse newcomers, and it gives each one a comparison table.

The first is main agent versus sub-agent. It is compared on who defines it, who invokes it and whose context window it uses, and it comes up in Stage 2 of the guided demo's guide. The second is tool versus hook, compared on who triggers it, whether the model is aware of it and what it is for. That one appears in Stage 3. The tables are repeated on purpose in the guide, the FAQ and the cheat sheet.